**Q: I normally just ask Claude for a doc. Why would I bother with a whiteboard first?**

Use Claude Whiteboards (in beta) when you don't yet know what the final version should be. It's a shared board where Claude arranges your ideas into diagrams, flows, and groups, and it suits work whose shape is still open: planning a launch, laying out the options for a decision, or running a retro.

Starting on a board doesn't cost you the doc. When the structure is settled, ask Claude to turn the board into a doc or a deck. A request such as "Turn this board into a project plan" is enough.